Uploading a file and pasting its text are both accepted ways to give the Claude Console the CA (certificate authority) certificate for an MCP tunnel on Claude Platform, where the feature is in research preview. Someone following the quickstart supplies `data/ca.crt`. The control for it is **Add certificate** on the tunnel detail page. When the certificate has been added, the **Needs certificate** badge that stood next to the tunnel's name is no longer shown.